**Where to see the host, port and key of a Claude Desktop SSH connection**

Checking or correcting the host, port or key that Claude Desktop uses for an SSH connection starts in the environment selector. Find the connection there, under either **SSH** or **Other machines**. Hovering over it gives you a gear icon to click. One more step is sometimes needed after the gear icon: if Desktop shows **Edit connection…**, select it to reach the connection's settings.